**What exactly counts as "routing accuracy" for support tickets, and what number should our Claude setup hit?**

Routing accuracy tells you how often a ticket lands with the appropriate team or individual on the first try. It is typically expressed as a percentage: correctly routed tickets out of total tickets. Industry benchmarks often aim for 90–95 percent, although the right figure can vary with the complexity of your support structure. The metric is useful whether or not an LLM does the routing, so it works for a Claude-based router and for other approaches alike. Set the specific threshold together with your support team.